**Context management for computer use agents**

Context management for computer use, as Anthropic's May 2026 article "Best practices for computer and browser use with Claude" defines it, has two goals. One is keeping total tokens bounded, and the other is keeping prompt caching effective so the same prefix isn't repeatedly paid for at full price. Anthropic found that it affects long-running-agent cost and latency more than almost any other optimization. The article covers three layers that compose: placing cache breakpoints, pruning old screenshots without breaking the cache, and summarizing history when pruning isn't enough.